Olivia runs content operations for a creator studio. Her writers keep a shared note of tone instructions and paste bits of it into Claude by hand, retyping the subject each time. She has asked an engineer to turn the habit into a proper tool.

The engineer can structure it as a routing workflow: the tool categorizes the request, then hands it to processing built for that category. Each category gets its own specific prompt that captures the right tone and approach. The prompt is written as a template, with a placeholder such as `[TOPIC]` where the user's input goes. An educational template, for instance, might open like this:

```
Develop a clear, engaging script about [TOPIC] ...
```

When a writer enters "composting" and it is classified as Educational, the application replaces `[TOPIC]` with "composting" and sends the finished prompt to Claude. Comedy, Reviews and the other categories each have a separate template.